**One address with a slash, one without**

TLS is working and terminal logins succeed on the self-hosted Claude Managed Agents server of a greenhouse-monitoring startup. The engineer is now in the identity provider's settings, unsure what to enter so that growers' support staff can log in from a browser.

The server's console, its built-in webpage, signs people in through the application registered for the terminal login. That application needs two additions, and they are written differently:

- **Redirect URI:** the server's HTTPS address, added as a second redirect URI, with a trailing slash: `https://cma.example.com/`
- **Allowed origin for cross-origin (CORS) requests:** `https://cma.example.com`

The engineer substitutes the startup's real hostname for `cma.example.com` in both. Opening the console and signing in then confirms whether the setup is right.